A warehouse-logistics platform calls Claude from three services that authenticate in three different ways. The lead engineer wants all of their traffic to land in one particular workspace and looks for a single switch.

The method depends on the kind of credential, because a Messages API request goes through the workspace its credential acts on:

| Credential | How the workspace is chosen |
| --- | --- |
| Federation token whose federation rule covers more than one workspace | Set `workspace_id` in the federation token exchange |
| Credential for more than one workspace | Send the `anthropic-workspace-id` header |
| Developer API key for one workspace | The key's scope sets it |

For a platform offering Enterprise Frontier Safeguards (EFS), each service needs its own check against this table. A request routed through the wrong workspace can succeed without EFS, so a working response won't reveal the mistake.